# Briefing: what passing looks like for a claude-for-msft-365-install change

Maintainers of claude-for-msft-365-install, a plugin in Anthropic's `anthropics/financial-services` repository, can read its `verify` skill as a set of checks with definite outcomes. Three of them are summarized here.

**Lint gate.** Two commands make up the gate, and the first must start from the repository root rather than the plugin directory.

```bash
python3 scripts/check.py           # from the REPO ROOT, not the plugin dir
bash -n claude-for-msft-365-install/scripts/<script>.sh
```

Besides linting every manifest, `check.py` self-installs a pre-commit hook that patch-bumps `.claude-plugin/plugin.json`. The skill says to run it before committing.

**Storage retention on macOS.** A helper function called `snap` runs `find` with `stat` over the `WebsiteData` tree (storage) and the `wef` tree (manifests) of Excel, Word and Powerpoint, then sorts the output. It is pointed at the real `$HOME` and called on either side of the script:

```bash
snap > before.txt;  <run the script>;  snap > after.txt;  diff before.txt after.txt
```

The diff should contain only the manifest that was removed. The job ends with restoring any planted files and diffing once more, to confirm that the machine was left as it was found.

**PowerShell parsing on Windows.** The parse check hands the raw text of `clear-addin-cache.ps1` to the `Tokenize` method of `PSParser` and collects errors in `$e`.

```powershell
$e = $null
[System.Management.Automation.PSParser]::Tokenize(
  (Get-Content -Raw .\clear-addin-cache.ps1), [ref]$e) | Out-Null
if ($e.Count) { $e | ForEach-Object { $_.Message } } else { 'parse ok' }
```

A non-zero `$e.Count` prints each error's message, and a clean file prints `parse ok`. It precedes the behavioural checks and runs on a real Windows host against Windows PowerShell 5.1.